A help desk analyst at a publisher gets several tickets in one morning. Editors say that Claude Desktop offers to import earlier sessions from their computers, and they ask whether the prompt is expected.

It is expected under the setting `claudeAiImport.bannerBehavior`, which controls the import prompt in Claude Desktop's managed configuration. Version 18.57950.1 (2026-12-08), an entry that also covers 18.57950.0, changed what happens when the setting is unset and import is on. In that case, Claude showed the import prompt when it found earlier sessions on the device.

The publisher has import on and never set this value, which explains the tickets. The team plans to walk editors through the move later, so the administrator sets `claudeAiImport.bannerBehavior` to `off`, which keeps the prompt off.